The managing partner of a small firm has been asked to write rules for how staff use AI, has nothing on paper, and expects whatever he writes to go stale. The `ai-governance-legal` plugin in Anthropic's Claude for Legal covers both the first draft and the upkeep.

He begins with `/ai-governance-legal:cold-start-interview`, which learns his AI governance practice and writes a practice profile. Then `/ai-governance-legal:policy-starter` drafts a firm AI usage policy from published model policies, adapted to that profile. Later, `/ai-governance-legal:policy-monitor` keeps the AI policy current with practice, and `/ai-governance-legal:reg-gap-analysis` diffs a new AI regulation against the firm's governance posture. The plugin also has `/ai-governance-legal:matter-workspace`, which manages matter workspaces at the practice level. Every output is a draft for attorney review.